**There's a `skills/` folder and some scratch files in my `/host/outputs` directory next to the agent's results. Is something wrong, and is that path fixed?**

Nothing is wrong, and the path is yours to choose. The Claude Managed Agents (beta) example spawn script creates a host directory for each session and mounts it at `/workspace` in the sandbox:

```bash
mkdir -p "/host/outputs/$ANTHROPIC_SESSION_ID"
```

The mount is the `-v "/host/outputs/$ANTHROPIC_SESSION_ID":/workspace` flag on `docker run`. Its purpose is to let you retrieve the session's deliverables after the sandbox exits. The same mount also collects the downloaded `skills/` tree and any intermediate files, which explains the extra content you're seeing.